Hannah let her Claude Agent SDK agent restructure a documentation repository, disliked the result, and resumed an earlier session expecting the Markdown files to return to how they had been. They stayed edited.

Sessions in the Claude Agent SDK save the conversation, meaning the prompts, tool calls, tool results and responses. They do not save the state of the filesystem. Going back to a session restores what the agent knows about the work, but files on disk keep whatever changes were made to them. For her goal of undoing edits, Hannah needs a separate feature, file checkpointing, which snapshots the file changes an agent makes and lets her revert them. She can keep using sessions for conversational context and rely on file checkpointing for rolling back files.